Before reading `content` from a Messages API response on the Claude API, check `stop_reason` for `refusal` if the model is one of these: Claude Haiku 5.5; Claude Sonnet 5.5 or 5.6; Claude Opus 5, 5.5 or 5.6; Claude Mythos 5, 5.1 or 5.2; Claude Fable 5, 5.1 or 5.2. On these twelve models a safety check can decline a request and still return HTTP 200. The behavior is called a classifier refusal, and its status for this API is Available.